**Which photographer requested this caption?**

A captioning service for wedding photographers runs on the Anthropic Python SDK. Its developer wants each Claude call marked with the photographer who triggered it.

OpenTelemetry baggage, key-value pairs sent in the W3C `baggage` header, does this. Attach a `user.id` entry, make the call in `try`, and detach in `finally`:

```python
from anthropic import Anthropic
from opentelemetry import baggage, context

client = Anthropic()

token = context.attach(baggage.set_baggage("user.id", "4f2a"))
try:
    message = client.messages.create(
        model="claude-opus-5-6",
        max_tokens=1024,
        messages=[{"role": "user", "content": "Hello, Claude"}],
    )
finally:
    context.detach(token)
```

The Claude API then sets `user.id` on its spans for that request, provided the W3C baggage propagator is registered with OpenTelemetry. Keep the value opaque, because the API drops an ID that contains an email address. It also leaves `user.id` unset if the organization has a HIPAA or FERPA data-handling restriction with Anthropic.